A processed `user.tool_confirmation`, the Claude Managed Agents (beta) event that allows or denies a paused tool call, is weak evidence when scripts can reach an API key, a Claude API access token or a self-hosted worker's cloud credentials. A script could have sent it. A TypeScript client that can't keep those credentials away from scripts needs two extra steps. It records its user's answer before sending it. It then runs a call whose `evaluated_permission` is `ask`, meaning the call needs approval, only if that record allows it.